**Why a Claude Code managed settings change shows null values**

The Compliance API tells you that Claude Code managed settings changed for an organization, but it never includes what those settings contain. Null in both value fields is therefore expected:

```json
{
  "type": "claude_code_managed_settings",
  "current_value": null,
  "previous_value": null,
  "current_version": 5,
  "previous_version": 4
}
```

The two version numbers, along with the string `settings_uuid`, identify the settings before and after, though each may be absent or null. `GET /v1/compliance/activities` delivers this `claude_code_managed_settings` entry within a `ClaudeOrganizationSettingsUpdated` activity.